"No exception means it ran quickly" was the rule behind the lightning-bolt badge in a crossword-clue generator. The app calls Claude Opus 4.6 with `speed: "fast"` and the `fast-mode-2026-02-01` beta header, shows the badge on every success, and gets complaints that nothing feels quicker.

The rule is wrong for this model. Claude Opus 4.6 doesn't support fast mode, Claude's faster inference configuration. With that beta header, the request succeeds anyway but runs at standard speed, and the response's `usage.speed` field reads `"standard"`. The badge should depend on `usage.speed` being `"fast"`.

The quiet success doesn't carry over to every platform. On Claude Models on Google Cloud (Anthropic managed), the same Claude Opus 4.6 request returns a `400` error even when the header is present. Getting real fast speed requires a supported model, for example Claude Opus 5.5.